`uses async tools, which that model does not support` points at the `fallbacks` list of a Claude Messages API request. This 400 `invalid_request_error` is returned when the request uses async tools and one of its fallback models doesn't support them. Go through `fallbacks` and, for each unsupported model, either delete the entry or swap in a model that supports async tools. If the list ends up with no models, omit `fallbacks` from the request altogether.